In Anthropic's Claude for Financial Advisors plugin, the portfolio-rebalance-review skill lists four things that do not count as agreement to save a portfolio in the analytics platform. They are invoking the review itself, a "go ahead" given before the save request that doesn't mention saving, a request for risk or stress figures made before the advisor has been told those figures need a save, and a standing instruction in the advisor's settings. When one of these is all Claude has, the skill directs it to ask.